Month by month, the agents that produce a regional news site's listings have become more hesitant. The scraper, editor and publisher agents, all on Claude Fable 5.2, share a notes file, and they now ask a human to sign off on fixing a typo.

The likely cause is accumulated caution. Careful instructions left over from past sessions collect in memory, notes and instruction files. Claude Fable 5.2 follows such instructions closely, which can produce approval requests that nobody needs. In early testing, Anthropic saw the pattern mostly when several agents worked together.

The remedy is to go through what the agents carry in context and take out the instructions that are outdated, applying those edits to new conversations only. The cleanup shouldn't remove every check: the site keeps its own confirmation step for risky or irreversible actions.